**What's the difference between "extended thinking" and the adaptive kind? I keep seeing both names while learning the Claude API and can't tell which is the modern one.**

Extended thinking is the older one: a deprecated setting for earlier Claude models. You turn it on with `thinking.type` set to `"enabled"` and give Claude a fixed thinking budget through `budget_tokens`. Adaptive thinking replaces it. There the type is `"adaptive"`, `output_config.effort` sets the depth, and Claude thinks when the request calls for it.

Your model decides which one you can use:

- Claude Opus 4.5 and Claude Haiku 4.5 have only extended thinking.
- Claude Opus 4.6 and Claude Sonnet 4.6 accept extended thinking, but it's deprecated on them, so migrate to adaptive thinking.
- Claude 4.7 and later models return a 400 error for `"enabled"`.